An owner can say "forest green and cream" or paste a website link during onboarding, and from then on every page that Anthropic's small-business plugin renders uses those colors, with no hex codes, color pickers or uploads involved. This works because colors and fonts are CSS custom properties such as `--ink` and `--font-body`: only token values change, never component patterns, and house defaults apply when no brand is known. The `smb-onboard` skill stores the brand in the Website, Brand colors and Logo fields of the `## Business context` block.